Release 0.17 of self-hosted Claude Managed Agents, like every release before it, has no workload authorization grants (WAG). Grants are the beta feature in which the server signs a short-lived JWT for an agent and exchanges it for an OAuth access token. These releases do not simply ignore the related configuration: they can't start when `agent_identity.wag` is set. An operator rolling back that far has to leave the setting out of the old release's configuration.